`getMeetingDetails(meetingId)`, in the webhook example of the Zoom plugin for Claude (anthropics/knowledge-work-plugins), fetches one meeting from the Zoom REST API. It first obtains an access token, then sends a GET to `https://api.zoom.us/v2/meetings/{meetingId}` with that token in an `Authorization: Bearer` header. The route `GET /api/meetings/:meetingId` calls it and passes four fields of the meeting back to its caller: `id`, `topic`, `start_time` and `join_url`.

```javascript
async function getMeetingDetails(meetingId) {
  const token = await getAccessToken();

  const response = await axios.get(
    `https://api.zoom.us/v2/meetings/${meetingId}`,
    { headers: { 'Authorization': `Bearer ${token}` } }
  );

  return response.data;
}
```